Suppose an agent's task involves two websites, but its browser can open connections to the whole internet. Any script that Claude runs there could forward what the page contains to a third host. Restricting outbound traffic to those two sites, using egress rules, is the condition for allowing scripts at all. Until such rules exist, do not turn on `javascript_exec`, the off-by-default script member of the beta browser toolset in the Claude Python and TypeScript SDKs.